Marta builds a recipe-planning app and calls the Claude API from her laptop with the `ant` CLI, the command-line tool for Claude Platform. Whenever she wants to check or change her saved sign-in settings, she opens JSON files in the configuration directory and edits them by hand.

She can do this work with commands. The CLI stores each sign-in under a profile, and the `ant profile` subcommands inspect and edit profile state directly. Three of them cover her routine: `ant profile list` lists the profiles, `ant profile get` inspects one, and `ant profile set` writes a setting.

```bash
ant profile list
ant profile get --profile other-ws
ant profile set workspace_id wrkspc_01... --profile other-ws
```

The `--profile` flag names the profile that the command works on. A command that names no profile uses the active one, which is `default` until she activates another.